A multiplayer board game site lets existing players add a Claude login. The developer's callback takes a shortcut: if the browser already has an active site session, it attaches the incoming Claude identity to that account.

Sign in with Claude, which is in beta, warns against this. The `sub` claim in the ID token is the value by which the site finds a person's account on later sign-ins. It must not be stored on an account only because the browser is logged in to that account. A logged-in user adding Claude is a special case with its own guidance, "If a logged-in user adds Claude to their account", to be read first; that flow starts from a form, not a link. Similarly, when a new `sub` matches an account by email and `email_verified` is absent, the player must log in again despite the active session.